An MCP server URL already belongs to an old credential in a user's vault, and you want a fresh credential for that URL, perhaps because the locked `client_id` must change. In Claude Managed Agents (beta), the key has to be released first, and the same holds for a `secret_name`. The step that releases it is credential archival: call `POST /v1/vaults/{id}/credentials/{cred_id}/archive` on the old credential, then create the new one under the freed `mcp_server_url`.